Customer-managed encryption keys (CMEK) is a feature that lets an organization supply its own key for encrypting data that Claude stores. The organization creates the key in its own cloud key service, which can be AWS KMS, Google Cloud KMS, or Azure Key Vault. Anthropic then uses that key to encrypt certain data at rest. The coverage is limited to certain data, so CMEK does not apply to everything that is stored.